**Reading information about one file in the Claude API**

To look up the metadata of a particular file without downloading it, a client of the Claude API puts the file's ID at the end of the `/v1/files` path and sends a `GET` request.

```http
GET /v1/files/{file_id}
```

Downloading needs the longer path `/v1/files/{file_id}/content`. The shorter request shown above is called Get File Metadata in the beta Files API.